Anthropic support can switch off an organization's IP allowlist when asked, through https://support.claude.com. The allowlist is a beta setting that denies covered requests from addresses outside an organization's listed ranges. This request is the fourth and final lockout step, meant for the case where no admin or owner can reach the allowlist settings page. For a Claude Enterprise organization, read that as no owner or primary owner, since admins there can't change the list.